**From Skill run to a file on disk: the order of events**

Moving a document out of an Agent Skill and into an application takes four stages on the Claude API. First, the Skill writes the file during code execution, since Skills run through the code execution tool. Last, the application stores the file or does further work on it. Between those two stages, the Messages API response supplies one identifier per created file, and the application hands each identifier to the Files API to fetch the content. Those identifiers are `file_id` values, located inside the response's code-execution tool result blocks.